Claude Certified Associate: Foundations, Claude Certified Developer: Foundations, and Claude Certified Architect: Professional are the three new role-based Claude certifications that Anthropic announced for members of the Claude Partner Network. The trio joined a certification that already existed, Claude Certified Architect: Foundations, which brought the number of role-based Claude certifications open to network members to four.